`claude ultrareview`, the non-interactive Claude Code subcommand for the research preview ultrareview cloud review, picks its target from its argument:

```bash
claude ultrareview
claude ultrareview 1234
claude ultrareview origin/main
```

The first form reviews the diff between the current branch and the default branch, and falls back to the whole repository when there is no merge base. The second reviews pull request 1234 on `github.com`. The third uses `origin/main` as the base branch to review against.